**Q: I'm new to protocol writing. Once Anthropic's clinical-trial-protocol skill finds a published protocol from a similar trial, what does it actually pull out of it?**

Six things. The research step of the clinical-trial-protocol skill, in the healthcare plugin of the anthropics/healthcare repository, tells Claude to extract the protocol structure, the endpoint definitions, the inclusion/exclusion structure, the statistical analysis plans, the visit schedules and the safety monitoring. The protocols come from the ClinicalTrials.gov MCP Server, through its `get_trial_details` tool. The skill's README adds that any protocol the skill generates is preliminary and does not substitute for professional biostatistician review, FDA Pre-Submission meetings or legal review.